**Lowering a Claude Team plan bill after someone leaves**

If a person leaves and the organization wants to pay less for its Claude Team plan, taking them off the member list is not enough. Their seat simply opens up for someone else, and no credit or refund follows right away. What brings the bill down is a smaller total seat allocation, a reduction that an Owner or Primary Owner submits and that applies from the next renewal.